# Worked example: tracing where a Claude Tag Bundle is attached

An admin at a Claude Enterprise organization wants to know which Slack channels were given a particular repository. In Claude Tag, such access lives in a Bundle, a named set of access such as connectors and repositories. The beta Claude Tag API reveals where each Bundle is attached through its targets.

With the Bundle's `capp_` ID in hand, the admin runs this Python code:

```python
client = anthropic.Anthropic()

targets = client.beta.organization.claude_tag.bundles.targets.list(
    "capp_011CZkZjLP1cWxj5EtMmdgbq"
)

for target in targets:
    print(f"{target.id}: {target.type}")
```

The list is paginated, but the `for` loop fetches further pages on its own. The raw response looks like this:

```json
{
  "data": [
    {
      "type": "slack_channel",
      "id": "btgt_011CZkZpBv9yQd6wKhAr8MnU1CZkZwPd5fSj8tMxUr3ZcH",
      "slack_channel_id": "slch_011CZkZmRt4vNq8sHbYw2KdX",
      "created_at": "2026-10-19T16:21:44Z"
    },
    {
      "type": "slack_workspace",
      "id": "btgt_011CZkZuMc3dVk7xQpGw9StZ1CZkZxRe6gTk9uNyVs4adJ",
      "slack_workspace_id": "slws_011CZkZnWa7xPc3uJfZe5LgT",
      "created_at": "2026-09-12T08:17:02Z"
    }
  ],
  "next_page": null
}
```

Both entries carry a `btgt_` ID. The first attaches the Bundle to a single channel, identified by `slack_channel_id`. The second attaches it to a workspace through `slack_workspace_id`, and that attachment extends to the workspace's channels. Two targets can therefore reach many more than two channels.

To cover the whole organization, the admin calls List Bundles, repeats the target listing for every Bundle, and matches each `slch_` ID to a channel and each `slws_` ID to a workspace plus its channels. Targets give an incomplete picture of Claude's access, so the admin also checks claude.ai for access and channels missing from the API lists.